**My reading is that on a marketplace, a commerce-agents merchant session can only stage changes to listings it actually pulled up itself. Is that correct?**

Yes. In the reference merchant agent of Anthropic's anthropics/commerce-agents repository, provenance (the record of which ids came from tool results) and caps are both tracked per session. As a result, a session can stage changes against the listings that its own tools returned and against no others. Staging means calling a `stage_*` tool such as `stage_price_update`, which records a change without touching live state until `apply_change` runs. The gates in `merchant_agent/gates.py` accept only listing and campaign ids that tools returned in this session, so an id that another session's tools fetched doesn't qualify unless this session's tools returned it too.